An open-source maintainer, Hye-jin, notices that commits made through Claude Code end with a `Co-Authored-By` line and that pull request descriptions carry an extra bit of text. Her project has its own wording for AI help, and she has been amending each commit by hand.

Claude Code's `attribution` setting customizes both. By default, commits get a git trailer such as `Co-Authored-By`, while pull request descriptions get plain text; with the key unset, Claude Code uses its standard attribution. The setting takes an object with `commit` and `pr` strings and a `sessionUrl` Boolean for the session link, and each part is set separately:

```json
{
  "attribution": {
    "commit": "Generated with AI\n\nCo-Authored-By: AI <ai@example.com>"
  }
}
```

It can go in any settings file, so she commits it to `.claude/settings.json`. Since `pr` is unset, pull requests keep the default text.